**Q: Same thinking setting, two different Claude models. Safe to assume identical behavior?**

Don't assume it. The `thinking` field is where you configure thinking on the Claude API, and what a given value does is defined model by model. How thinking is displayed has defaults too, so check those alongside the value. The thinking types also differ from one another in a tool loop: adaptive thinking reasons when the request calls for it, extended thinking is deprecated, `"between_tools"` does no reasoning but returns progress updates with text after a tool result, and `"disabled"` produces no thinking. One more rule applies: a turn runs with a single setting, so finish the turn before you change `thinking`.